**Linking an MCP toolset to its server**

*How does Managed Agents know which MCP server my permission setting is for? Do I repeat the URL?*

The link is the name. In Claude Managed Agents (beta), the `mcp_server_name` of an `mcp_toolset` entry must match the `name` of a server in the agent's `mcp_servers` array. In this Python example both are `github`:

```python
agent = client.beta.agents.create(
    name="Dev Assistant",
    model="claude-opus-5-6",
    mcp_servers=[
        {"type": "url", "name": "github", "url": "https://mcp.example.com/github"},
    ],
    tools=[
        {
            "type": "mcp_toolset",
            "mcp_server_name": "github",
            "default_config": {
                "permission_policy": {"type": "always_allow"},
            },
        },
    ],
)
```

The URL appears only in `mcp_servers`. The `always_allow` permission policy lets this server's tools run without confirmation, so reserve it for an MCP server that you trust.